**Collection filters in the Linear GraphQL API**

Collection filters apply to has-many relations in the Linear GraphQL API, such as an issue's `labels`. The linear-api skill's reference in the anthropics/claude-tag-plugins repository shows three keywords for them: `some`, `every` and `length`. In its examples, `some` and `every` wrap a filter object, while `length` wraps a comparison with a number.

```graphql
{ labels: { some: { name: { eq: "bug" } } } }
{ labels: { every: {...} } }
{ labels: { length: { eq: 0 } } }
```